"Find the edge of Claude's evolving capabilities" is a section of the Claude Academy course AI Fluency for Scientists (beta). It teaches that AI capabilities are advancing rapidly, so being truly AI literate means staying adaptive, keeping an experimental mindset and learning to think bigger about what is possible. Learners finish with a first-hand sense of how far AI can go today and a more ambitious version of one of their own ideas.